Reporting the best version so far, raising the number of reps per variant, or moving to another target: these are the choices left when tuning one lever of a Claude-powered app has reached the noise floor. The floor is reached when rerunning the eval with no code change flips cases between pass and fail by as much as a round of edits moves the score. In the failure categorization of `/claude-api hillclimb`, this condition is the variance bucket.